**`specification/<stage>/<name>` in MCP extension repositories**

`specification/<stage>/<name>` is the path where each Model Context Protocol (MCP) extension's specification MUST sit inside an `ext-<area>` repository, according to SEP-3392 (created 2026-09-25). `<stage>` is `experimental`, `beta` or `stable`, and `<name>` is either a file or a directory. The stage directory MUST match the extension's stage and is the only required marker of it. An extension MUST NOT appear under more than one stage directory. In this example, the extension names are illustrative:

```
ext-tasks/
  specification/
    experimental/
      partial-results.md
    beta/
      steering.md
    stable/
      tasks/
        2026-07-28/
        draft/
    archived/
```